Having found thousands of accessible regions in human cells, a stem cell researcher wants to know which sequence patterns recur in them. His peaks came from nf-core/atacseq 2.1.2. The bio-research plugin's reference for that pipeline, in the GitHub repository anthropics/knowledge-work-plugins, covers this step under downstream analysis and gives one command for motif analysis:

```bash
findMotifsGenome.pl consensus_peaks.bed hg38 motifs/ -size 200
```

The command takes `consensus_peaks.bed` as its first argument, followed by `hg38`, `motifs/` and the option `-size 200`. The input file contains the consensus peaks, meaning the peaks merged across replicates. The pipeline places it in `macs2/narrowPeak/consensus/` under the results folder, so the researcher runs the command from that folder or supplies the path to the file.